A disallowed domain or a maximum content size named in a `400` message points to a specific mismatch in self-hosted Claude Managed Agents. The agent has web tools, and its configuration reaches beyond what the server permits. The rules it breaks are the server's limits on what agents can read. Saving the agent and starting sessions with it keep failing until the two agree, so update the agent to fit.